Compliance Access Key scopes in the Claude Compliance API are immutable: they are fixed when the key is created. Moving off the retired `read:compliance_org_settings` scope therefore takes three steps in order. First, create a new Compliance Access Key with `read:compliance_org_data` selected. Second, update the integration to send that key. Third, delete the old key.